**Q: My agent conversations with Claude get really long. Can the Messages API shrink the older context by itself, and when does that kick in?**

Yes. In the beta Claude Messages API (`POST /v1/messages`), add an edit of type `compact_20260112` to `context_management.edits`. It automatically compacts older context once the request reaches the trigger threshold. The `trigger` field is optional and takes an `input_tokens` trigger; without it, compaction starts at 150000 input tokens. This example lowers the threshold to 100000:

```json
{
  "context_management": {
    "edits": [
      {
        "type": "compact_20260112",
        "trigger": {"type": "input_tokens", "value": 100000}
      }
    ]
  }
}
```

Note that `context_management` can't be combined with the separate top-level `compaction` parameter in the same request.